Removing an authorization server from Claude Tag's federated agent access doesn't give back its slot among the 5 registered addresses. The server's audience address remains registered until someone deletes it separately. Each registered address also serves a single role, either gateway or authorization server, never the two at once. The place to find and remove the leftover audience address is the **Gateways** table.